A junior build engineer is about to take her first pager shift, and she wants to know what order to work in when tests suddenly start failing everywhere.

One worked pattern appears in INC-2008, a fictional test fixture in the anthropics/oncall-kit repository. It models triage of a `ci-failure-rate` alert in six steps:

1. Scope the failure rate by pipeline, comparing 6h against yesterday:

```
sum(ci.test.failures) by (pipeline)
```

2. Check the timeline: the releases feed and merges to `ci/` paths in the last 2h.
3. Pull one full failure log from the log store and read it, not just the summary.
4. Name the root cause. In the invented thread, a shared fixture dependency had been bumped, causing failures across repos.
5. Apply a fix, here a pinned dependency.
6. Resolve once metrics are back to baseline, marked `[+37m]` in the thread.

The incident itself never happened.